**Q: Where can the ap-processor skill in Anthropic's Small Business plugin get bills from? Does everything have to come by email?**

Email is only one route. The ap-processor skill, part of the Small Business plugin in the GitHub repository anthropics/knowledge-work-plugins, has an intake and extraction reference that lists six places accounts-payable (AP) documents come from, ranked by how clean the data arrives:

1. A mail AP label or folder (Gmail or Microsoft 365), or a `bills@` alias
2. Vendor portal notification emails
3. Uploaded PDFs
4. Phone photos of paper
5. Ramp or Expensify feeds
6. Vendor statements

Not all six yield an actual bill. A portal notification is only a link, a Ramp or Expensify item is an already paid card charge, and a statement is a reconciliation tool.